**Manual custom GitHub App setup for Claude Code Action: the five steps**

Manual setup of a custom GitHub App for the Claude Code Action, as laid out in `docs/setup.md` of anthropics/claude-code-action, runs through five steps:

1. Create a new GitHub App.
2. Scroll to "Private keys", generate a private key and download the `.pem` file, keeping it secure.
3. Click "Install App" on the app's settings page and select the repositories where Claude will be used.
4. Add the app credentials to the repository secrets.
5. Update the workflow so that it uses the custom app.